An organization that wants Claude Code to block all plugin marketplaces, the official Anthropic one included, can do it with an allowlist that has no entries. In managed settings, that means giving `strictKnownMarketplaces` an empty array:

```json
{ "strictKnownMarketplaces": [] }
```

Leaving the key out produces the reverse result. With no value set, which is the default state, the allowlist doesn't apply and users may add any marketplace.